Anthropic's position on training with enterprise data, as stated for customers of Enterprise Frontier Safeguards (EFS), has a single condition: explicit permission. Without it, enterprise data isn't used to train Claude models. EFS itself is a beta Zero Data Retention offering for eligible organizations that use Claude's most capable models, in which Anthropic doesn't retain the prompts and responses of covered Messages API requests.